**Caught an `APIStatusException` from the Claude PHP SDK. How do I get the error type as a string?**

Read `value` on the exception's `type` property, using PHP's nullsafe operator `?->`:

```php
try {
    $client->messages->create(...);
} catch (\Anthropic\Core\Exceptions\APIStatusException $e) {
    echo $e->type?->value;  // "rate_limit_error", "overloaded_error", etc.
}
```

The `...` stands for your request arguments. In the Anthropic PHP SDK, `type` is the property that classifies a Claude API error, and `value` holds the string, such as `"rate_limit_error"` or `"overloaded_error"`. With `?->`, the expression evaluates to null if `type` is null, so the catch block stays safe in that case.